Every time a teammate wants the cleanup agent to run, they message Chiara, who opens her laptop and types `npx tsx agent.ts`. She has become the bottleneck, and the work stops when she goes on holiday.

An agent built with the Claude Agent SDK, in TypeScript or Python, does not have to stay on a personal machine. It can be deployed to Docker, to the cloud, or to CI/CD, and the SDK's guide for this topic is called Hosting. For a recurring job on the team's repository, Chiara could run it as part of their CI/CD setup.

The SDK's prerequisites are Node.js 18.14+ or Python 3.10+. The `ANTHROPIC_API_KEY` environment variable should be set in the shell that runs the agent, because the SDK doesn't load `.env` files automatically. Errors such as `Not logged in` or `Invalid API key` are the cue to check it.